**How sandboxed code reaches MCP servers with the network denied**

A script can run with network permissions completely denied and still use Model Context Protocol (MCP) tools. The script calls function stubs that the host placed in the sandbox, the host picks up those calls through an in-process or stdio channel, and the host then sends each one to an MCP server as a `tools/call` request. Whether the runtime is Deno, `isolated-vm`, Monty, pctx or Wasmtime, these steps are identical. Together they form the integration pattern of MCP programmatic tool calling, also known as code mode.